Sign-ins and sign-outs for one organization are read from Anthropic's Compliance API by using a key restricted to that organization. Narrowing the query with a filter does not serve the same purpose, because activities that belong to an account are not returned once results are filtered by organization. The Activity Feed parameter with this behavior is `organization_ids[]`.